A property management company gave a dozen contractors access to build agents. Its maintenance service identifies the tenant from information attached to each session, and the agents work in a shared code repository that those same contractors can push to.

Self-hosted Claude Managed Agents 0.20.0 widened what both kinds of access allow. A person with the `developer` role became able to set session metadata to pose as someone else. That matters to any service that trusts session metadata in headers or agent tokens, as this maintenance service does, so only trusted people should keep the `developer` role.

The release also began telling agents to follow the skills stored in a Git repository's `.claude/skills` directory. Anyone who can commit there can shape what agents do, so check who has commit rights on each repository that sessions use.